**Q: What happens when reading past the end of an array behaves differently in the two languages? Does the Claude Code Migration Kit have guidance?**

It does. Out-of-bounds indexing is one of the suggested rows in the construct-mapping table of the kit's rulebook template, `templates/RULEBOOK.md`. The row lists three things the language you are porting from might do: raise, return a sentinel value, or exhibit undefined behavior (UB). Whichever applies, the advice is to replicate that behavior explicitly in the ported code.

The template singles out one mismatch for a warning. A target that silently returns undefined where the original raises is, in its words, "a defect factory."